**Parking an allowed custom tool call until the server echoes it (Managed Agents, Rust)**

Between approving a paused custom tool call and executing it, a Claude Managed Agents (beta) client has to remember the call's name and input. A `HashMap` keyed by `call.id` does that. Execution later has two conditions: the map held an entry for the echoed ID, which is taken out at that point, and the echoed decision is `BetaManagedAgentsUserToolConfirmationResult::Allow`. Both checks use the `UserToolConfirmation(echo)` event, through `echo.tool_use_id` and `echo.result`.

```rust
let mut approved = std::collections::HashMap::new();

// After sending an Allow confirmation for the paused call:
approved.insert(call.id.clone(), call);

// On UserToolConfirmation(echo); Decision = BetaManagedAgentsUserToolConfirmationResult
if let (Some(call), Decision::Allow) = (approved.remove(&echo.tool_use_id), echo.result) {
    // run the tool with call.name and call.input
}
```